**Avoiding the loss of a live session's files during manual cleanup**

Removing a sandbox object by hand destroys the session's `/workspace` files, except under a `Retain` reclaim policy, so self-hosted Claude Managed Agents operators on Kubernetes verify first. The case is a session deleted without archiving whose volume stayed. With port-forwarding active and `ANTHROPIC_API_KEY` set, query the server using the first command below. Session details in the reply show it still exists, and cleanup must not proceed. A `404 Not Found` reply saying `Session not found` clears the way for the second command, `kubectl delete sandboxes` (`sandboxclaims` on clusters other than GKE).

```bash
ant --base-url http://127.0.0.1:8400 beta:sessions retrieve --session-id <session-id>
kubectl -n cma delete sandboxes -l anthropic.com/session-id=<session-id>
```